Ngozi has rewritten the login flow in a mobile app's backend and wants a deep cloud review of her branch, with results tied to the part that worries her. She isn't sure whether she can add a remark to the command.

With `/code-review ultra` in Claude Code, she can. The `ultra` argument runs ultrareview, the deeper review in the cloud, which requires a claude.ai account among other requirements. It changes how the trailing text is read. A single word is taken as a base branch or PR number, so `/code-review ultra develop` compares against `develop`. Longer text that doesn't name a branch or PR becomes a note attached to the review:

```text
/code-review ultra check my auth changes
```

That command reviews her current branch, and Claude relates the findings to her note. Without `ultra`, the same words would be read as the review target.